An associate general counsel is deciding how much paperwork to chase before setting up post-closing tracking, and she wants to know what each extra document would actually get her.

In Anthropic's claude-for-legal repository, the corporate-legal plugin's integration-management skill ties the output of `--init` to its input. PA means purchase agreement, and Required Consents are those named in the PA's schedule.

| Input | What you get |
|---|---|
| Full PA | Complete workplan + Required Consents with deadlines + PA dates |
| PA + contract list | Full tracker + contract assignment tier list |
| Deal summary / to-do list | Standard workplan skeleton, Required Consents as placeholders |
| Nothing | Standard workplan scaffold; attorney fills in consents and contract lists |

Of these inputs, only the agreement supplies consent deadlines and key dates, and adding a contract list brings the tiered assignment list. A summary alone leaves placeholders for her to complete.